**Does ultrareview work on Bedrock?**

It doesn't. Ultrareview, Claude Code's research-preview code review that runs a fleet of agents in a cloud sandbox, isn't available on Amazon Bedrock. The same is true for Google Cloud's Agent Platform and Microsoft Foundry.

The command still does something on those three providers, which can be misleading. If you type `/code-review ultra` there, Claude Code runs a local review in your session instead of the cloud review. The output you get is therefore a local review, even though you used the `ultra` argument. Real ultrareview runs as a cloud session on Anthropic's infrastructure and requires a claude.ai account.